**Q: We have an internal reporting job that pulls organization data with an Admin API key. I'd love to add a step where Claude summarizes the results. Can the same key send that message?**

No, an Admin API key can't call Claude. It works with the APIs that manage and report on an organization, such as the Admin API and the Compliance API, and Messages isn't one of those.

If the summary step authenticates with a key, give it a Developer API key, the kind that works with the APIs that call Claude, including Messages, Files, and Managed Agents. Your job would then hold two secrets: the Admin API key for the reporting calls and the Developer API key for the message. The Claude Console lists Developer API keys on its **API keys** page.